Graduate students keep a single conversation with a thesis coaching assistant for a whole semester, and Claude fetches their citations from a reference server. The Java backend moved to Claude Opus 5.6, which rejected the server's name. The developer renamed it in the request settings and now has to deal with the months-old conversations.

With the MCP connector, renaming a server in `mcp_servers` (Java: `mcpServers`) and `tools` is enough only for new conversations. A running conversation's history holds `mcp_tool_use` blocks, the records of earlier calls to that server, and each has a `server_name` field. Every such block that is sent back needs the new name as well. The field is `serverName` in Java and PHP, and `ServerName` in C# and Go.

One warning applies: changing those blocks edits earlier turns. Because of that, the developer might need to drop the failing blocks from those conversations on Claude Opus 5.6.